**Storing a custom GitHub App's credentials for Claude Code Action**

A workflow that runs the Claude Code Action through a custom GitHub App needs the app's ID and its private key, and both belong in repository secrets. Open the repository's Settings → Secrets and variables → Actions and create two entries. Copy the contents of the downloaded `.pem` file into one, and put the ID from the app settings into the other. The setup guide in anthropics/claude-code-action names the first `APP_PRIVATE_KEY` and the second `APP_ID`.